Truncation applies to the labels of dynamic workflows in Claude Managed Agents (beta). The server cuts the name of a workflow run, and the name of each phase within it, to 64 characters. It cuts their descriptions to 256 characters. Like the other workflow limits, these lengths are set by the server and can't be configured.